**Three features, three measurement plans**

A travel company has three features on the Claude API and wants an eval for each. An eval pairs a grading method, which judges output quality, with side-channel metrics, which the runner logs per case alongside the grade. Comparing the features shows how both choices follow from the feature itself.

*Destination tagger.* It returns one region from a fixed list. The output space is constrained, so an exact-match check measures the answer directly and costs nothing. A judge would add expense without measuring anything more.

*Booking parser.* It converts a customer's message into JSON. Structured data is also a constrained output, so a programmatic check fits. Format adherence is worth logging here, since that side-channel metric applies when output is structured. The parser also runs during checkout and must answer in under 10 s. A hard ceiling like that is a reason to pick the metric it concerns, so latency joins the list.

*Itinerary writer.* It produces free-form prose, and the owner cares whether the plan is appealing and sensible. Someone proposes checking that each city name appears in the text because the check is free. That would be the classic error of choosing a programmatic test on price for a property that needs judgment. Open-ended output with many valid phrasings calls for a judge. Format adherence does not apply, and no response-time ceiling exists for this feature.

Two rules produced all three plans. The grader is the cheapest method that fits the output's shape and truly measures what the owner values. The side-channel metrics are those that matter to the particular product flow.